**I look up names for `claude_proj_` IDs using the same one-week window as my cost report, and a few never resolve. What should I change?**

Widen the window on the name lookup. Get Chat Project Usage leaves out any project that had no chat activity between `starting_date` and `ending_date` (`startingDate` and `endingDate` in Java and PHP, `StartingDate` and `EndingDate` in C# and Go). A project in your Usage and Cost Analytics API report (beta) can therefore be absent from that week's response.

The range can start as early as January 1, 2026. A wider range can return the name only if the project had chat activity somewhere outside your original week.